Stripping every sampling parameter from a request is the only form that passes on Claude API version `2026-10-21` for this model, because that version rejects any value at all; on other versions, the non-default values are the ones refused. The same request can't set a manual thinking budget through `budget_tokens`, which no longer exists there. It can leave out `thinking` entirely, and adaptive thinking will run. All three behaviors describe Claude Sonnet 5.